Five tools are available to Claude for U.S. legal research through Paxton's connector. The three search tools are `search_administrative_decisions`, `search_case_law` and `search_legal_research`. The remaining two are `get_citator_info` and `get_source_text`. Together they make up the tool list of Paxton Legal Research, a read-only connector in the Claude marketplace that cannot edit or upload documents.